An Owner at a solar-panel installer hands the infrastructure developer two secrets for linking the private job-scheduling server to claude.ai. The developer assumes that one is a spare and is about to paste the same value everywhere.

Neither is a spare. An MCP tunnel in Claude Enterprise, which makes a private Model Context Protocol (MCP) server usable as a custom connector, has two tokens with different jobs:

- The connect token belongs with `tunnel-client`, the container that opens outbound connections to Anthropic.
- The setup token belongs with `setup`, the component that adds its certificate authority (CA) to the tunnel so that Anthropic can verify the proxy's certificate.

The tunnel credentials are four items in all: these two tokens, the CA, and the server certificate of the proxy, `mcp-proxy`. An Owner creates the tokens under **Organization settings > Tunnels**.